After finding an old Claude key in a forgotten configuration file, the developer of a language-school scheduling service wants the application to stop carrying a permanent secret for launching its agent sessions.

Workload Identity Federation fits this goal. It gives the application short-lived Claude API access tokens, so no long-lived Claude API key exists to leak. For a Claude Managed Agents (beta) workload, the preferred setup is a federation rule enabled only in that workload's workspace. Where federation is not an option, the fallback is an API key scoped to that one workspace.

The single-workspace limit matters because whoever can start sessions in a workspace can reference its vaults, where agent secrets are stored. Either credential is for the application. The agent itself should not receive a Claude API key or access token, even through a vault.